A user's conversation with an AI model can be condensed into a short, high-level usage summary such as "explain economic concepts" or "troubleshoot code." Summaries of this kind allow patterns of AI usage to be discovered from the bottom up. Producing them is the job of Anthropic's privacy-preserving analysis tool, which the company applied to Claude.ai conversations for its February 2026 study of AI collaboration skills, the AI Fluency Index.